**Writing unit tests for my text editor tool handler. Which command values need a test case, and what should each one do?**

Four values of `command` need coverage in a handler for Anthropic's text editor tool on the Claude API (`text_editor_20250728` for Claude 4 and later models):

- `view` reads and returns file contents. It can also list a directory.
- `str_replace` replaces text in a file, swapping `old_str` for `new_str`.
- `create` creates a new file from `file_text`.
- `insert` inserts text at a location, placing `insert_text` after line `insert_line`, where 0 means the beginning of the file.

Each call also carries a `path`. Since replacements should match exactly one location, give `str_replace` extra tests for several matches and for none.